Rafael administers a shared repository where an agent built with Claude's TypeScript Agent SDK connects to several external tool servers. One afternoon he switches off a noisy HTTP server from his control panel and wonders whether the change belongs only to the session he has open.

His panel calls `toggleMcpServer()`, the `Query` method that enables or disables an MCP (Model Context Protocol) server. For a stdio, SSE, or HTTP server, the toggle does more than change the running session: Claude Code also saves the choice for the project. Rafael should treat the switch as a project-level decision rather than a one-session experiment.

In the session itself, disabling the server disconnects it and removes its tools. If that server was added mid-session with `setMcpServers()`, removing its tools requires Claude Code v2.1.285 or later.